**Getting the contact-center view on screen in an iOS app**

An iOS developer whose Zoom contact-center service starts with no view showing should make sure that the returned view controller gets pushed or presented, and that this happens on the main thread. That advice comes from the iOS troubleshooting page in the contact-center skill of the Zoom plugin for Claude (anthropics/knowledge-work-plugins). According to that page, the view stays absent either because of a wrong navigation presentation path or because handling is missing for `fetchUI`.